# Claude Code's managed files and Claude Desktop

An organization can control Code sessions in Claude Desktop through claude.ai admin settings and through Claude Code's managed settings on each computer, such as `managed-settings.json`. Claude Desktop v3.1623.0 (2026-10-20) made several breaking changes so that the computer's own settings also count where claude.ai admin settings apply.

The local-session ban, `disableDesktopLocalSessions`, began stopping Code sessions on that computer from starting or resuming, while sessions already running carried on. The text "true" started working like the boolean; earlier versions had ignored it. The saved-password ban, `disableSshSavedPasswords`, left stored SSH passwords in place but stopped offering or using them. A managed-settings file that failed to load blocked local Code sessions from starting or resuming until it was fixed.

For `sshHostAllowlist`, the list of permitted SSH hosts, the computer's list became a limit of its own: admin settings could not admit a host missing from it. An empty or malformed list switched SSH off, whereas an absent list left the admin list to decide alone. Jump hosts also came under the rule, each matched by its `HostName` on every list that is set. That covers `ProxyJump` hosts and the host in a `ProxyCommand` of this form:

```
ssh -W %h:%p host
```

Version 3.1623.4 (2026-10-22) followed with two more changes. When managed settings set `allowManagedPermissionRulesOnly`, plugins loaded by the app had to ask before using tools they pre-approve. For third-party deployments, the release narrowed which servers in `managed-mcp.json` are stopped by `isLocalDevMcpEnabled` set to `false` or by `allowedPluginMcpServers`. A local MCP server with `${VAR}` only in its `env` values was allowed to run, and one with a variable in its command or arguments remained stopped.